Tomás opens Claude Code dozens of times a day for quick fixes and wonders whether the built-in plugin that reads `AGENTS.md` files makes each launch wait. It does not. The agents-md mod, which ships inside Claude Code, hooks the `session.start` event in every mode of its `instructionFiles` option. The hook passes the start straight through and sends the usage row for the configured mode without awaiting it, so the session's start never waits on the plugin.

The hook does one more thing that concerns Tomás, who configured the plugin long ago. The option was first keyed `projectInstructions`, and a value still stored there is honoured for now while `instructionFiles` reads as its default. The first `session.start` of a load says in the transcript how that stored value was read, for example `both` as `claude-md-and-agents-md`.